# Reference card: where strict tool use runs and what it caches

Strict tool use (`strict: true` on a tool definition) makes Claude's tool inputs follow a JSON Schema. This card lists its supported models, its platforms and its data handling.

**Supported models**

| Family | Model IDs |
|---|---|
| Fable | claude-fable-5-2, claude-fable-5-1, claude-fable-5 |
| Mythos | claude-mythos-5-2, claude-mythos-5-1, claude-mythos-5, claude-mythos-preview |
| Opus | claude-opus-5-6, claude-opus-5-5, claude-opus-5, claude-opus-4-8, claude-opus-4-7, claude-opus-4-6, claude-opus-4-5-20251101 |
| Sonnet | claude-sonnet-5-6, claude-sonnet-5-5, claude-sonnet-5, claude-sonnet-4-6 |
| Haiku | claude-haiku-5-5, claude-haiku-4-5-20251001 |

Two of these IDs carry a date suffix: claude-opus-4-5-20251101 and claude-haiku-4-5-20251001.

**Platforms**

The feature has stable status on each of the seven platforms listed for it:

- Claude API
- Amazon Bedrock
- Amazon Bedrock (bedrock-runtime)
- Claude Platform on AWS
- Claude Models on Google Cloud (Anthropic managed)
- Claude Models on Google Cloud (Google managed)
- Microsoft Foundry

**Data handling**

Strict tools are processed by a grammar pipeline. That pipeline caches one thing, the JSON schema, and keeps it for up to 24 hours since its last use. Prompts are not stored, and Claude's outputs are not stored either.

For zero data retention (ZDR), the eligibility of strict tool use is qualified. Restrictions apply to the models designated as Covered Models, so a model's presence in the table above shows that it supports the feature and does not settle its ZDR terms.